Olumide built a travel-planning agent in the anthropics/agent-sdk-workshop repository and wants learners to understand which of its parts matter. Telling them to "play around with the setup" produced shrugs.

The repository's agent README template offers a more concrete pattern under "Component selection", part of its "What to tinker with" heading. It suggests two experiments, one that adds and one that removes:

```markdown
- Try adding [sub-agent X] — does it improve [specific thing]?
- Try removing [tool category Y] — what breaks?
```

A sub-agent is a helper agent, and a tool category is a group of tools the agent can use. Olumide replaces the bracketed placeholders with his own parts. His first line proposes adding a fare-checking sub-agent and asks whether price accuracy improves. His second proposes removing the calendar tools and asks what breaks.